Apollo, ZoomInfo, Clay, RocketReach, Clearbit and Cognism are the six products to which Lusha claims to be "a modern alternative" on its plugin page in the Claude marketplace. The intended users named on the same page work in sales, marketing, RevOps and recruiting. Lusha's plugin lets Claude find and enrich B2B contacts and companies.